CCU metering on Claude Platform on AWS and Claude in Microsoft Foundry is pre-tax. A CCU (Claude Consumption Unit) is the $0.01 USD unit that Anthropic reports to the marketplace for invoicing, and the reported quantity does not include tax. AWS Marketplace handles tax for Claude Platform on AWS, and Azure Marketplace handles tax for Claude in Microsoft Foundry.